The offline installer for Claude Desktop on third-party (3P) is distributed to Windows devices in one of two ways, depending on what each device already has. On a device without the app, provision the package for all users. On a device that already has the standard package, follow the procedure for replacing the standard package with the offline package, which starts by listing the installed and provisioned packages.